An order-of-magnitude increase in finding volume is what security teams should plan for and rehearse before it happens. A spreadsheet and a weekly meeting cannot carry intake, triage and remediation tracking at that level. To practice, a team replaces the usual tabletop scenario, in which a single critical CVE (a catalogued vulnerability) with a working exploit lands on a Monday, with one in which five arrive in the same week. The five-incident exercise is a recommendation of Anthropic's Zero Trust for AI agents guide.